An identity architect wants the access tokens that Claude Desktop obtains to name her company's gateway as their intended recipient. Her identity provider is not Entra ID, and she knows it supports RFC 8707.

Claude Desktop on 3P has an attribute for this: `resource`, in the `inferenceIdpOidc` object (since version 2.7032.0) that defines the organization's OpenID Connect identity provider. It holds the access-token audience of the gateway or proxy, written as an https URL or an AD FS relying-party identifier.

Two conditions must both hold, and hers do: `bearerTokenType` is set to `access_token`, and the identity provider supports RFC 8707. With Entra ID, `resource` stays unset, because the scopes decide the audience there.

She warns staff before the rollout, since users must sign in again after `resource` is changed.